**Comparison: agents for engineering and agents for recurring business work**

The startups interviewed for Anthropic's Claude Code guide for startups (August 20, 2026) built two broad kinds of agents.

**Engineering agents** handle code review, testing and continuous integration (CI).

- At Translucent, founder Jack O'Hara's favorite is the "Translucent code reviewer." It fans out across a change, reviews it from several angles and synthesizes the findings "the way one of our senior engineers would but faster than any one person could."
- Clay has an agent for bug triage that, according to Kareem Amin, works from the first pass to suggesting code changes for fixes.
- ClickHouse co-founder and CTO Alexey Milovidov reported that nearly every stage of the database company's development lifecycle had become an autonomous loop. Two purpose-built agents, designed to fix flaky tests and find missing test coverage, ranked #2 and #3 among contributors to the ClickHouse repo. A separate family of agents handles operations, and the team builds and iterates on those agents with Claude Code.

**Process agents** speed up recurring and often tedious work. Self-service data analytics was among the most common processes that the guide saw accelerated by Claude.

- Clay built an internal analytics agent.
- Heidi uses Claude Code to categorize customer and clinician feedback alongside usage data, surfacing signals that matter for product insights.
- ClickHouse and Omni ship products that package this kind of AI data analysis, powered by Claude.
- Crosby summarizes thousands of legal documents with subagents.
- Commure sweeps claims data to flag anomalies across sites.
- Translucent continuously mines hospital financial data for warning signs that no analyst team could catch in time.

Clay, ClickHouse and Translucent appear on both lists.